At a streaming service, one team calls its filter a row of chips, another built a segmented control, and a third talks about facets. Rafael, a junior designer, plans to ask Claude only for "filters" and worries that the screens labeled differently will be missed.

In a pattern consistency audit in Claude Cowork, where Claude looks for every surface that already solves a design problem, the fix lies in the prompt: name the variants to search for. Chips, segmented controls, dropdowns and facets are how the same design intent shows up under different names, and naming them widens Claude's search. Rafael writes his request with the list spelled out, asking Claude to "find every surface in our product using something similar (chips, segmented controls, dropdown filters, faceted sidebars)."